"Will this still run next spring if nobody touches it?" The manager of a seed nursery puts the question to the contractor who built a tool that drafts planting guides with the Claude API. No developer will be on call after the handover.

The contractor's answer rests on API versioning. Each request names a version in its `anthropic-version` header, and for any given version Anthropic preserves the existing input parameters and the existing output parameters. What the tool sends and reads under its version stays part of that version.

Two limits apply. The assurance is a general one: Anthropic generally will not break usage that follows the API as documented in the reference, so the tool should not lean on undocumented behavior. A version can also grow, with new optional inputs, new output values and changed conditions for specific error types, so the tool must tolerate additions.